**Reading a "Fast mode is on" message**

A Slack message from Claude such as `Fast mode is on for this thread. Switched to claude-opus-5-5, since the previous model has no fast mode.` tells you two things: faster, higher-cost output was enabled, and the session moved to the model it names. The model is mentioned when a switch took place. All participants in the conversation can read the message, and it says "channel" instead of "thread" for a top-level command. This is how Claude Tag confirms `!fast`.